**Identifying a service account in Terraform results**

A service account listed by the Anthropic Terraform provider carries two identifiers and one optional piece of prose. The admin-chosen slug identifier appears in `name`, while the tagged ID of the account appears in `id`. Any free-text explanation of the account, which is optional, is found in `description`. All three are read from the entries of `items` in the `anthropic_service_accounts` data source.